Making new items in a Kit email marketing account from Claude is handled by a set of creation tools. Email content has `create_broadcast`, `create_sequence`, `create_sequence_email` and `create_snippet`. Audience records have `create_subscriber`, `create_tag` and `create_custom_field`. Landing pages, products and webhooks have `create_landing_page`, `create_product` and `create_webhook`. All ten appear in the tool list of the Kit MCP, Kit's listing in the Claude marketplace.